For a directory of tech conferences, Claude looks up each event on the web, opens its page and computes date ranges. There are thousands of events and no hurry, but the developer fears that a cheaper background route would take away the lookups.

Tool use is supported in the Message Batches API, which runs Messages requests asynchronously at 50 percent lower cost. That support covers all server tools: web search, web fetch, code execution, MCP connectors, advisor and tool search. The directory's requests can keep web search for finding events, web fetch for reading pages and code execution for the date math.

Async tools are the exception, because batch requests do not offer them. A batched request that includes the `wait_20261101` tool, or sets `status` on a `tool_result` block, returns a validation error, so the developer leaves both out.